Brand Personality is a short part of the guideline template in the Brand Voice plugin, a Tribe AI plugin for Claude Cowork. It holds three entries: an archetype for the brand, a brief personality sketch labeled "If our brand were a person", and a list of the core values expressed in the brand's voice. As a sample archetype the template offers "The Expert Friend", described as technically deep but never condescending.